After a week of back-to-back meetings, a project manager has lost track of who agreed to do what. The notes are in several documents and the follow-ups are spread through his inbox. With Claude's Google Workspace integration, announced by Anthropic on April 15, 2025, he can ask Claude to pull together meeting notes from last week, identify action items from follow-up email threads, and search relevant documents for additional context. Claude brings these findings to him directly. It also provides inline citations, references placed within the answer, which he can use to verify the source of each item and confirm that Claude is working from the most recent context.